The rollout plan that a nonprofit's program director drafted for Claude Enterprise lists its milestone as "good adoption soon," and nobody can tell at the monthly meeting whether they are ahead or behind. What the plan lacks is a pace goal. A pace goal states which groups should be active by when, and what breadth (how many members use Claude) and depth (how much they rely on it) count as on track versus behind. It is checked month by month on the way to the rollout objective. It must be concrete against a signal the admin can actually read in Claude Enterprise analytics. "Every granted group returning weekly within eight weeks" is a pace, while "good adoption soon" is a wish. Once the dashboard has signal, the director reads it against the rewritten goal.